**The `continue_conversation` argument of `send_query()`**

`continue_conversation=True` tells `send_query()` to reuse the same conversation, which turns separate calls into a multi-turn exchange. The function lives in `research_agent/agent.py`, the Python module built on the Claude Agent SDK in the Claude Cookbook recipe "The one-liner research agent" (September 12, 2025). The first call below opens the conversation, and the second carries the flag.

```python
from research_agent.agent import send_query

result1 = await send_query("What is Anthropic? Only do one websearch and be concise")
result2 = await send_query(
    "What are some of their products?",
    continue_conversation=True,
)
```